A supplier-vetting agent for a furniture maker lets Claude run server tools before it writes a summary. After a refusal, the code always resends the untouched request to a backup model along with the refusal's token. On runs where tools had already executed, the Claude API answers:

```text
fallback_credit_token: this token must be redeemed by continuing the partial response (append the assistant content from the refusal)
```

Fallback credit (beta, `fallback-credit-2026-07-01`) credits a retry for what the first model read from its cache, and the retry takes one of two forms. One resends the original body with the token. The other appends the refusal's assistant content so that the partial response is continued. When server tools ran before the refusal, the second form is required.

One exception applies: if that request also set an output format or forced a tool, the token can't be redeemed.